# Lifecycle of the road trip planner's resources, from install to teardown

This timeline tracks the Claude Managed Agents resources behind Anthropic's road trip planner quickstart, and the file `claude-lock.json` that records them.

**Install.** Change into `managed-agents/roadtrip-planner` and run `npm install`. Running `claude "walk me through setting this up"` at this point reads `skill.md` and drives everything else; the following stages describe the manual path.

**Authenticate and configure.** Run `ant auth login`, or put `ANTHROPIC_API_KEY` in `.env`. Copy the template with `cp .env.example .env`, then fill in `NATIONAL_PARK_SERVICE_API_KEY` and `WINDY_API_KEY`.

**Provision.** `./agents/setup.sh` works in two passes. First `ant apply` creates the environment, the vault and two agents, and writes every ID into `claude-lock.json`. Secrets are the one thing `ant apply` leaves alone, so the script then stores the two vendor keys in the vault as credentials.

**Run.** `npm run dev` serves the chat at http://localhost:3000. The app reads `claude-lock.json` to find its resources.

**Decide on version control.** In the quickstarts repository the lock file is ignored, since every reader creates a separate set of resources. For a project of your own, the README says to commit it.

**Revise.** A new model, prompt or set of tools for either agent means editing that agent's file and re-running the script. `ant apply` publishes a new version, and new trips pick it up.

```bash
./agents/setup.sh      # after editing an agent file
./agents/teardown.sh   # when finished
```

**Tear down.** `./agents/teardown.sh` archives everything that was set up and removes `claude-lock.json`.